**Q: On our Windows machines we have tooling that matches on command lines, and it needs each Bash command from Claude Code as a single argument. Is there a setting for that?**

The managed setting `disableWindowsBashCommandSplit` covers this. It was listed as added for Windows in Claude Code 2.1.335, dated December 3, 2026. Setting it to `true` keeps Bash commands in one argument, for tools that match command lines.

Three limits came with it:

- It applies on the Pro and Max plans.
- It needs v2.1.319 or later.
- Long commands may fail when it is `true`.

Weigh that last point before turning it on: your tooling gets each command as one argument, but a long Bash command may not succeed.